A developer at a logistics company has a Python agent that hands route analysis to helper agents. Her code looks for finished text in every hand-off result, and it crashes whenever the helper is still working.

In the Claude Agent SDK for Python, these hand-offs go through the built-in `Agent` tool, which launches a subagent. Its output, read from `UserMessage.tool_use_result`, has three shapes, and the `status` field tells them apart. `"completed"` means the task finished. `"async_launched"` means it is a background task. `"remote_launched"` means Claude Code dispatched it to a cloud session, which `sessionUrl` links to and `taskId` identifies. She should branch on `status` before reading any other key.

```python
def describe(result: dict) -> None:
    if result["status"] == "completed":
        print(result["content"])
    elif result["status"] == "async_launched":
        print("Background agent:", result["agentId"])
    elif result["status"] == "remote_launched":
        print(result["taskId"], result["sessionUrl"])
```